When HIPAA eligibility is a requirement for a workload, letting an agent carry on a conversation while a slow tool runs in Claude Managed Agents is not an option. The reason is the scope of the status: Managed Agents is marked "Not eligible" for HIPAA, and the marking extends to each of its sub-features. The beta feature that provides this behavior, async tools, is covered along with the rest.